# Troubleshooting a Python Agent SDK script on a new machine

These entries cover symptoms that can appear when a script built on `claude_agent_sdk` runs somewhere new.

**`query()` raises `CLINotFoundError`.** The SDK did not find the Claude Code CLI. Try reinstalling the package:

```bash
pip install --force-reinstall claude-agent-sdk
```

**`query()` raises `ProcessError`.** The process failed. Print `e.exit_code` in the handler to see the exit code it returned.

**`query()` raises `CLIJSONDecodeError`.** Parsing the response failed. Printing the exception, as in `print(f"Failed to parse response: {e}")`, shows the error.

**The sandbox is enabled, yet commands are not sandboxed.** Start by confirming that the sandbox settings contain `"enabled": True`, since `enabled` defaults to `False` and is the key that switches on sandbox mode for command execution. Then look at the environment. Sandboxing relies on platform support, and Linux additionally needs tools like `bubblewrap` and `socat`.

Check stderr as well. If an enabled sandbox fails its startup check, the Python SDK by default writes a warning to stderr and goes on to run commands unsandboxed. Developers who arrive from the TypeScript SDK may not expect this, because there `failIfUnavailable` defaults to `true`. In Python the stricter behavior has to be requested:

```python
options = ClaudeAgentOptions(sandbox={"enabled": True, "failIfUnavailable": True})
```

With that key in place, a failed startup check surfaces as a `ResultError` raised by `query()`. Catching `ResultError` requires Python Agent SDK 0.2.140 or later.